Beekeepers send links to an advice bot, and most point to short blog posts. Now and then someone shares a scientific paper on mites, and that single request dwarfs the rest. The developer has started rejecting any address ending in ".pdf", which annoys users and misses other huge pages.

The bot uses Claude's web fetch tool, which has no extra fee on the Claude API but bills fetched content as standard tokens once it enters the conversation context. A 500 kB research paper PDF comes to about 125,000 tokens, against about 2,500 for an average 10 kB webpage.

The built-in guard is the web fetch tool's `max_content_tokens` parameter. Setting it protects against inadvertently fetching large content that would consume excessive tokens. The developer should choose a limit that fits what beekeepers usually share and what the bot's budget allows.